**Getting certificate files into server pods**

A media company is deploying its video captioning agent on Kubernetes with a self-hosted Claude Managed Agents server. The server fetches short-lived gateway tokens through the `oauth_exchange` credential supplier, and it authenticates with a client certificate to the assertion callback, the company's HTTP service that returns signed statements. The certificate and key sit on an engineer's laptop, and she is considering baking them into a custom image.

The server chart has a setting for such files. Put the certificate files, plus any client secret, in a Kubernetes Secret. Give that Secret's name in the chart's `server.extensionFiles.secretName`. Then point `cert_file`, `key_file`, and `secret_file` at their paths under `/run/cma-server/extension-files/`. For files named `client.pem` and `client.key`, the callback's authentication setting reads:

```yaml
auth: { type: mtls, cert_file: /run/cma-server/extension-files/client.pem, key_file: /run/cma-server/extension-files/client.key }
```

A client secret is referenced the same way, with `secret_file` set to its path in that directory.